A shared workspace in which team members build on one another's AI work is how one Claude marketplace listing describes its product. The plugin's stated aim, given in its tagline, is to "Bring your team's context, tools, and work to Claude". That plugin is called Type, and its page is found at claude.com/marketplace/plugins/type.